At six months, a scientist who has worked through a structured process for choosing a research problem is expected to decide faster because a framework is in place, to handle adversity productively, and to face no existential crises because risks were mitigated. Those three expectations make up the "6-Month" list of expected outcomes in scientific-problem-selection, a skill in the bio-research plugin that Anthropic publishes in its knowledge-work-plugins repository on GitHub.